"Why doesn't this say how you decided whom to believe?" A personnel manager at a furniture factory asks this after reading the investigation write-up that counsel sent him. He also notices that it has no references to specific documents.

Both omissions are by design in the internal-investigation skill of the employment-legal plugin, in Anthropic's claude-for-legal repository. For an HR summary, the skill tells Claude to leave out four things: privilege analysis, credibility methodology, legal exposure assessment and attorney mental impressions. It also tells Claude not to include entry IDs, the identifiers of items in the investigation log, or document citations. Those references stay in the investigation memo.

What the manager does receive is the material for a disciplinary decision: a factual summary without legal analysis, a finding on each allegation, and a recommended action.